`GET /crm/v4/objects/{from}/{id}/associations/{to}` is the HubSpot CRM v4 endpoint that lists a record's associations, meaning its links to records of another object type. It returns the associated record IDs and their types, and it accepts the parameters `limit` and `after`. Its write counterpart is a `PUT` that names both records in the path. The API reference of the HubSpot plugin in `anthropics/claude-tag-plugins` describes that `PUT` as idempotent, so repeating it has the same effect as sending it once.

```
GET /crm/v4/objects/{from}/{id}/associations/{to}

PUT /crm/v4/objects/{from}/{fromId}/associations/{to}/{toId}
Body: [{associationCategory, associationTypeId}]
```